Infrastructure-as-code is the rule at a robotics startup, so the platform engineer plans to script everything about its Git repository of Claude add-ons: test it, hook it up, and tear it down when a project ends.

Only the testing step can be scripted with the Plugins API, which serves Claude Enterprise organizations. Such a collection is a plugin marketplace, and marketplaces are created, connected to repositories, and deleted in claude.ai, not through this API.

What the API offers is a check of marketplace content before it is connected, through either of two endpoints:

```http
POST /v1/organizations/plugin_marketplaces/validate_repository
POST /v1/organizations/plugin_marketplaces/validate_archive
```

Both take an Enterprise Admin API key. Although they are `POST` calls, the `read:plugins` scope also grants marketplace validation. The engineer automates the check and writes up the create, connect and delete steps as manual tasks in claude.ai.